"Common Errors — Zoom MCP Server" is a diagnostic guide that ships with the zoom-mcp skill of the Zoom plugin, a partner-built Claude plugin in the GitHub repository anthropics/knowledge-work-plugins. It sits at `partner-built/zoom-plugin/skills/zoom-mcp/troubleshooting/common-errors.md` and describes the most frequent issues met when using Zoom's MCP (Model Context Protocol) server. Its entries fall into five groups: authentication issues, scope issues, search and retrieval issues, connection issues, and parameter and call-handling issues.